The head of a museum's visitor services wants to know how attendance has shifted across the seasons. The figures sit in the museum's MotherDuck data warehouse, but he has never written a database query, and the one colleague who can is away.

His missing skill is not a barrier for the MotherDuck integration in the Claude marketplace, according to its listing. It says users can explore, visualize and manage their data "using natural language–no SQL skills required." The integration connects an AI assistant to the MotherDuck warehouse, so he can phrase the attendance question in ordinary words instead of SQL. The listing names three activities that work this way: exploring the data, visualizing it and managing it. He begins with the "Add to Claude" link on the MotherDuck listing.